**Checking an agent's skills and MCP servers**

Telling an Anthropic skill from a custom one comes down to the `type` value, `"anthropic"` or `"custom"`, in the sample output of the Claude API's List Agents endpoint (`GET /v1/agents`, Managed Agents beta). The custom one also carries a `skill_`-prefixed `skill_id`, and both have a `version`; these entries live in the agent's `skills` array. MCP servers, each given by `name`, `"type": "url"` and `url`, live in `mcp_servers`.

```json
{
  "mcp_servers": [
    {"name": "example-mcp", "type": "url", "url": "https://example-server.modelcontextprotocol.io/sse"}
  ],
  "skills": [
    {"skill_id": "xlsx", "type": "anthropic", "version": "1"},
    {"skill_id": "skill_011CZkZFNu9hAbo3jZPRgTmx", "type": "custom", "version": "2"}
  ]
}
```